**US-only inference in a newly created staff organization**

*We already use US-only inference on Claude Platform. I figured the employee org we created in the Verification Portal for EFS needs no review on that front. Right?*

Check it rather than assume. When your company uses US-only inference and you create an internal organization (the one for your own staff's use of Claude) in the portal, confirm that each of its workspaces has the US-only inference setting before any requests go out from it. Look at every workspace, including the new one where you set up Enterprise Frontier Safeguards (EFS), which is in beta. A portal-created organization also can't send requests until it has its own credits or a contract.